A scheduled task in Claude is set up through conversation. Tell Claude what the task is and how often it should run, look over the proposal Claude returns, and click **Schedule**. Should no proposal appear, open **Scheduled**, click **New task**, and choose **Create with Claude**. A new task may be set to act without asking for approval, so open it afterward and check its approval mode. Claude's safety guidance says not to schedule tasks that access sensitive files.